**Q: Zoom Video Management channels: which scopes for create, read, list, update, delete?**

According to the granular OAuth scopes reference in the partner-built Zoom plugin for Claude (`anthropics/knowledge-work-plugins`, oauth skill), the channel endpoints map as follows:

- Create a channel: `video_mgmt:write:channel`
- Get channel details: `video_mgmt:read:channel`
- List channels: `video_mgmt:read:list_channels`
- Update channel: `video_mgmt:update:channel`
- Delete channel: `video_mgmt:delete:channel`

Every one of the five is also listed with an `:admin` suffix, for instance `video_mgmt:delete:channel:admin`. Note that listing channels and reading a single channel have different scopes: the list endpoint uses `list_channels`, while the detail endpoint uses the singular `channel`. Creation uses the verb `write`.